The `bar-prep-questions` skill in the Law Student plugin of Anthropic's claude-for-legal repository has a rule for students sitting a state-specific exam day, such as CA, LA, the FL state essay, VA or the NY Law Exam. Claude is to weight some sessions toward state content and ask whether a session should be MBE-style federal/majority rule, state-specific essay subjects, or mixed. It must never silently default. If the student says "mixed" or doesn't answer, Claude is to generate a mix and label each question `[MBE / UBE default]` or `[CA-specific]`.